Most of a crowdfunding platform's calls to Claude go through the `anthropic` Ruby gem. One call targets a path that the gem has no method for, so an engineer wrote it with raw `net/http`, copying the API key into the headers and adding a retry loop by hand.

That duplicate plumbing can go. The Anthropic Ruby SDK's client has a `request` method for undocumented endpoints, and it retains the benefits of the client's authentication, retries and so on:

```ruby
anthropic = Anthropic::Client.new
response = anthropic.request(
  method: :post,
  path: '/undocumented/endpoint',
  query: {"dog": "woof"},
  headers: {"useful-header": "interesting-value"},
  body: {"hello": "world"}
)
```

`method` is the HTTP verb as a symbol and `path` is the endpoint. `query`, `headers` and `body` are hashes for the query string, the request headers and the payload. The values shown are placeholders to be replaced with the endpoint's real ones.